**Help-desk reply: "Can I get an Admin API key for the monthly spend report?"**

Thanks for the ticket. I can't issue that key, because none exists on our setup. We use Claude Models on Google Cloud (Anthropic managed), which is the Claude API run by Anthropic and reached through our Google Cloud project. It doesn't support API keys of any type, and Admin API keys are included in that. The Admin API itself is available for managing workspaces, but requests to it carry Google Cloud credentials like every other call.

Your report needs three things:

1. **An identity with the right role.** The offering has three predefined IAM roles. Usage and cost calls are allowed by just one of them, `roles/claude.admin`. The Safety Cases API (beta) has the same restriction.
2. **The right API.** The Usage and Cost Analytics API is available in beta. The older Usage and Cost API is marked legacy, and on this offering only its usage endpoint is there, so don't build on its cost endpoint.
3. **The right base URL.** Send usage and cost requests to the base URL without the workspace. Workspace endpoints, rate limit endpoints, the Activity Feed, and the Safety Cases API (beta) go there too.

You also asked about two extras. Current limits can be pulled into the report through the Rate Limits API, which is for reading them. Organization and workspace spend limits are handled in the Claude Console.

If the report later has to break activity down by our own customers, look at user profiles, which this offering supports for end-customer attribution.